**A shortcut to a bigger disk blocks isolated sessions**

Kwame's laptop is short on space, so he turned `.claude/worktrees` in his project into a symlink that points at an external drive. Now `claude --worktree feature-auth` stops with an error that names that path.

Claude Code refuses to create a worktree, a separate working directory with its own files and branch, when any of three paths is a symlink: `.claude`, `.claude/worktrees`, or the worktree directory itself. The error message identifies which path is symlinked. Kwame needs to remove the symlink and retry the command.

Older releases behaved differently. Before v2.1.212, if a repository already contained a committed symlink at one of those paths, worktree creation followed it and could create files outside the repository.

To keep a worktree on the other drive, Kwame can create it himself with `git worktree add` and run `claude` inside it.